`result.type` gives the outcome of one request in a Claude API Message Batch. In the Ruby SDK, every entry yielded by `results_streaming` has a `result`, and its `type` is `:succeeded`, `:errored`, `:canceled` or `:expired`. A `case` statement is the typical way to branch on it.

```ruby
client.messages.batches.results_streaming(batch.id).each do |entry|
  result = entry.result
  case result.type
  when :succeeded then puts result.message.stop_reason
  when :errored then puts result.error.error.type
  else puts result.type # :canceled or :expired
  end
end
```